In a text adventure game, Claude Haiku 5.5 plays the narrator, and each save file stores the full conversation, including the model's reasoning, to send back on the next move. The studio plans two features: letting players rewrite an earlier choice in place, and resuming saves through a publishing partner's separate account.

Both collide with the rules for returning thinking blocks to Claude Haiku 5.5. First, changing earlier turns invalidates thinking blocks, a breaking change from Claude Haiku 4.5, so a conversation that sends them back must stay append-only. A change of mind goes in as a new user turn at the end. Second, the blocks work only in the account that produced them or in an account linked to it. Unless the partner's account is linked, each save has to be replayed through the account that produced it.